If a safety check flags a message on Claude Opus 5.6, Opus 5.5, or Opus 5 and the conversation pauses rather than changing models, the next move belongs to the user. One path is sending the unchanged message to a less capable model by hand. The other is revising it and trying the Opus model again. This pause is what the Claude apps and Claude Code do when automatic model switching, the **Switch models when a message is flagged** toggle, is off.